**Worked example: reviewing pull request 1234 from a script**

A maintainer wants ultrareview, Claude Code's research preview cloud review, to examine pull request 1234 on `github.com` and comment on it. The tool is the `claude ultrareview` subcommand.

The argument selects the target. With none, the subcommand compares the current branch with the default branch, and it falls back to the whole repository when no merge base exists. A base branch, as in `claude ultrareview origin/main`, reviews against that branch. A number reviews that pull request, which is the case here.

The script can't answer a trust question, so an untrusted folder would end the run with `Error: Workspace not trusted`. Adding `--trust-workspace` (v2.1.309 or later) trusts the folder for this single run. Trust lets git and Claude Code run programs named in the folder's git configuration and project settings, so the maintainer runs from a branch whose code is trusted. The PR number precedes the flag, which takes no value.

```bash
claude ultrareview 1234 --post --trust-workspace > findings.txt
```

The `--post` flag (v2.1.227 or later) overrides the `--no-post` default and publishes one plain comment from the maintainer's GitHub account. Had the target been a branch, Claude Code would ignore the flag and say so. Passing `--no-post` as well would cancel the post.

Three outcomes are possible:

- **Success:** the findings print, the post starts right afterward, and the link appears on stderr.
- **The run fails, is stopped, or times out:** nothing is posted.
- **The review completes but the comment isn't posted:** stderr carries the reason, and `findings.txt` holds the findings for posting by hand.